`evaluation/json_results/evaluation_results_level_three.json` stores the aggregate Level 3 metrics of the Claude Cookbook's retrieval augmented generation (RAG) guide, published in July 2024. The record is labeled "Summary Indexing + Re-Ranking". It holds four retrieval averages (precision, recall, F1 and Mean Reciprocal Rank) along with the end-to-end accuracy of the final answers. This Python code writes it:

```python
with open("evaluation/json_results/evaluation_results_level_three.json", "w") as f:
    json.dump(
        {
            "name": "Summary Indexing + Re-Ranking",
            "average_precision": avg_precision,
            "average_recall": avg_recall,
            "average_f1": f1,
            "average_mrr": avg_mrr,
            "end_to_end_accuracy": e2e_accuracy,
        },
        f,
        indent=2,
    )
```